The developer of a ski-resort lift-pass system wrote two carefully scoped helper agents and wants the agent in charge to use those and a copy of itself, nothing improvised on the spot. She switched off inline agents in one place and wonders whether that covers everything.

It doesn't. In Claude Managed Agents (beta), the `multiagent_20261001` config has two blocks: `subagents` for direct delegation and `workflows` for workflow runs, which handle work with many pieces. Each block has its own `inline_agents` setting, so restricting the lead to its listed agents means disabling it in both. In the Python SDK, with `reviewer` and `test_writer` already created through `client.beta.agents.create`, the lead's argument looks like this:

```python
multiagent={"type": "multiagent_20261001",
            "subagents": {"type": "enabled",
                          "predefined_agents": [reviewer.id, test_writer.id, {"type": "self"}],
                          "inline_agents": {"type": "disabled"}},
            "workflows": {"type": "enabled", "predefined_agents": [reviewer.id],
                          "inline_agents": {"type": "disabled"}}},
```